**Q: Can LlamaParse tell me what kind of document something is, or break a long one into parts?**

Both are capabilities that LlamaParse lists for its Claude marketplace plugin. Classification sorts documents into known types. Splitting divides a document's pages into individual sections that are pre-defined.

The qualifiers matter: the classifier works with known types, and the splitter works with sections defined in advance. The two operations also act at different levels, since classification assigns a type to a document while splitting organizes the pages inside one. They sit next to LlamaParse's other document understanding capabilities, which are parsing, schema extraction, and indexed search.